A wedding-venue booking app had a helper agent paused, waiting for the couple to confirm a deposit request. They closed the chat, the app interrupted that helper, and the developer then looked for a wrap-up message from the model. None came.

That is the expected result in a Claude Managed Agents (beta) multiagent session. A child thread waiting on your client is blocked on `requires_action`. A `user.interrupt` against it closes each pending tool call with an error tool result reading `"Tool execution was interrupted before completion. Please retry."`, then re-emits `session.thread_status_idle` with `stop_reason: end_turn` directly. The model is not sampled, so no reply is generated at that point.

The app should treat that idle event as the outcome of the interrupt. A thread belonging to a dynamic workflow run is covered by the separate workflow interrupt rules instead.